**Needing compaction or context editing inside a thread**

A developer who relies on compacting a conversation on demand, or on most kinds of context editing, cannot use those features with message threads, which are in beta and avoid resending the conversation on each turn. There is a narrower option. On the Claude API, Claude in Microsoft Foundry and Claude Platform on AWS, threads accept a single form of compaction that fires at a token threshold.